Most assets in most plants are not instrumented, so a breakdown with no sensor data at all is the usual case rather than a degraded one. A diagnosis can still go ahead using technicians' close-out notes, the maintenance history, photos and the manufacturer's manual, provided it states clearly that no sensor evidence was available. That is the position of the evidence reference for breakdown-diagnosis, a skill in the Claude for Manufacturing plugin from Anthropic.